A junior analyst tries to download Kansas Medicaid manuals from the command line and gets a redirect every time, never a document. The fraud-detection skill in Anthropic's anthropics/healthcare repository logged this behavior in `STATES.md`, its checklist for scraping state Medicaid policy, and marks Kansas as browser-only.

The Kansas row names two obstacles. The whole KMAP portal is OAM-gated, so a curl request receives a 302 redirect to `obrar.cgi`. The portal's 50 per-service manuals for fee-for-service (FFS) billing also sit behind a Kendo dropdown, in which a ContentID leads to a PDF whose name carries a revision suffix.

The analyst should therefore open https://portal.kmap-state-ks.us/PublicPage/Public/ProviderManuals in a browser and choose each manual from the dropdown. The checklist marks Kansas done (`[x]`) with a PDF count of 15.